**Where prompts go when the provider is Agent Platform, Bedrock, or Foundry**

An administrator who wants conversation content to go only to the organization's configured inference endpoint gets that behavior from Claude Desktop on third-party (3P) with any of three providers: Amazon Bedrock, Microsoft Foundry, or Google Cloud's Agent Platform. Sending content only to the endpoint doesn't mean that all three providers treat it alike, since data handling at the endpoint varies by provider. With Microsoft Foundry, the content ends up on infrastructure that Anthropic operates even though the app delivers it nowhere except the endpoint.